**Q: My Python script loops over several workspaces with one organization-scoped Claude key. Must I build a new client for each?**

No. The Claude Python SDK lets you set the `anthropic-workspace-id` header on an individual call through `extra_headers`, so one client can name a different workspace each time:

```python
client = Anthropic()  # reads ANTHROPIC_API_KEY

message = client.messages.create(
    model="claude-opus-5-6",
    max_tokens=1024,
    messages=[{"role": "user", "content": "Hello, Claude"}],
    extra_headers={"anthropic-workspace-id": "wrkspc_01AbCdEfGhJkLmNpQrStUvWx"},
)
```

The other way is per client. `default_headers` applies the header to every request from that client, which suits code that stays in a single workspace:

```python
workspace_client = Anthropic(
    default_headers={"anthropic-workspace-id": "wrkspc_01AbCdEfGhJkLmNpQrStUvWx"},
)
```

A Developer API key scoped to the organization needs the header on every Claude API request, whichever way you supply it.